**I tested Resumable Messages with Claude Sonnet 5.5 on Bedrock and liked it. Will Sonnet 5.6 work the same way there, or should I look at another cloud option?**

Look at another option. Claude Sonnet 5.6 isn't on the Resumable Messages list for Amazon Bedrock or for Amazon Bedrock (bedrock-runtime). Both of those lists include Claude Sonnet 5.5 and Claude Sonnet 5. For Sonnet 5.6, the beta is listed on Claude Platform on AWS and on Microsoft Foundry (hosted on Azure). Resumable Messages let a long response pause and finish in a later request with a resumption token. If you stay on Bedrock with Sonnet 5.5, AWS GovCloud is excluded, and bedrock-runtime requires InvokeModel rather than Converse.